A `subtype` of `"success"` on a Python Agent SDK `ResultMessage` does not prove that the run went well. The model may have refused (`stop_reason` is `"refusal"`), a deferred tool may have been missing on resume (`"tool_deferred_unavailable"`), or Claude Code may have reported an error instead of a model response (any other `stop_reason`). The flag that catches all three, and that is also set on every `error_*` subtype, is `is_error`.

```python
def classify(message):  # message is a ResultMessage
    if message.subtype == "success" and message.is_error:
        if message.stop_reason == "refusal":
            return "refused"
        if message.stop_reason == "tool_deferred_unavailable":
            return "deferred tool missing"
        return "reported error"
    return message.subtype
```